The `anthropic-version` and `content-type` headers are both required on direct HTTP requests that call Claude through the Claude API. `anthropic-version` carries the API version, of which `2026-10-21` is one example. `content-type` takes the value `application/json`. With the example version, the pair looks like this:

```
anthropic-version: 2026-10-21
content-type: application/json
```

These are sent in addition to authentication.